**Does the Anthropic SDK pick a different API version when it talks to Amazon Bedrock?**

*I figured going through Bedrock would shield me from changes to the SDK's defaults.*

It doesn't. The latest version of the Anthropic SDK sends API version `2026-10-21` by default, and that default also applies to requests routed through Amazon Bedrock.

This matters for older models. On Bedrock's `bedrock-runtime` endpoint (the `InvokeModel` and `Converse` APIs), Claude models numbered 4.6 or lower don't support `2026-10-21` on Bedrock. A request that sends that version to one of them, for example `global.anthropic.claude-opus-4-6-v1`, can come back as a 400 error. Before upgrading the SDK, check whether any Bedrock model your code calls is numbered 4.6 or lower, and if so, stay on the SDK version you use today.